**Besides cost-driven pruning, what else falls in the "no fix, just stop" bucket for preserved thinking?**

Two more causes: a missing predecessor and an unrecorded strip-and-retry. Both belong to Tier 4 ("Stop") in the severity tiers for preserved thinking, the Claude API check that ties each `thinking` block to the `system` prompt, `tools` and earlier messages that produced it on models such as Claude Haiku 5.5 and Claude Opus 5.5. Neither has a workaround, so the harness has to quit doing them. Until it does, the cost returns in every conversation that reaches the behavior. Keep these apart from an ordinary retry, which is Tier 0: it leaves the compared prefix unchanged and needs no action.